Customers of Noor's bakery keep placing duplicate orders. Her AI-built order form shows nothing after they press Submit, so they press it again. When a payment fails, the form displays only the word "Error".

Both symptoms fall under Feedback & Error Handling, a criterion from the Claude Academy lesson "Discernment for user experience" in the course "AI Fluency for Builders". It asks two things of an AI-built interface: does it acknowledge user actions, and does it explain what to do when something goes wrong? Noor's form fails both parts. She can specify a visible confirmation after an order is submitted, and an error message that tells the customer the next step after a failed payment, then test each case in the rebuilt form.